Working with agents, with sessions, and with environments means calling `/v1/agents`, `/v1/sessions`, and `/v1/environments` respectively, and one retention rule spans all three when you use Claude Managed Agents self-hosted sandboxes (beta). None of the three is treated differently from the others. The rule is the feature's zero data retention (ZDR) status: not eligible, with self-hosted Managed Agents under Legacy ZDR as the exception.